To investigate a jump in cloud spend, Claude Cowork can draw on warehouse cost tables, traffic and deploy activity, and merged code changes. Those come from Snowflake, Datadog and, optionally, GitHub. Permissions and access stay under the user's control. The mechanism for giving Claude each of these tools in the cost anomaly workflow is a connector, added separately per tool.